**Q: Trying to capture debug output from Claude Code, but I get "Debug log not written to" and my path. Fix?**

Read the rest of that message, because Claude Code includes the fix in it. `Debug log not written to <path>` means the debug log didn't get written at the location shown as `<path>`, and the accompanying text says what to do.

One such fix is to restart Claude Code with a different path passed to the `--debug-file` flag:

```
claude --debug-file <different-path>
```

A new `--debug-file` path is one example of what the message may recommend. If yours suggests a different step, follow that step.